**Can I limit which Claude models a team uses, and how hard those models work?**

Yes, on Claude Enterprise plans a custom role covers model access as well as features. In Organization settings > Roles, open the role and use the Models tab of the role editor. There you select the models the role is allowed to use. Three further settings are optional: a maximum effort level, which is set per model, plus a default model and a default effort level for the role. Click "Save role" when finished. Because custom roles are assigned to groups, attach the role to the team's group, and note that it affects only members whose role is set to "Custom."